**`DESK_CONCURRENCY` in the Research Desk workshop**

`DESK_CONCURRENCY` is the setting to lower when rate limits hit during a big ticker sweep in Anthropic's Research Desk workshop, a Claude Managed Agents exercise in the anthropics/cwc-workshops repository. Its default is 4. A sweep fans out one analyst session per ticker, and the workshop's troubleshooting table pairs the lower setting with a second measure: sweeping fewer tickers live. The full watchlist is meant as the take-home version.